**Why acceptance tests are off by default in terraform-provider-anthropic**

Tests that interact with real cloud resources could incur fees, and that is why the Anthropic Terraform provider's default test run leaves out its acceptance tests. A contributor to anthropics/terraform-provider-anthropic who runs the test script plainly gets the schema tests and the unit tests. The command for that default run is `scripts/test`:

```sh
$ scripts/test
```